The advisor tool (beta) on the Claude API involves two models. The executor is the top-level model of the request, and the advisor is the model set on the tool itself. The pairing has a rule: the advisor model must be >= the executor model. An invalid pair returns a 400 error. One example pairing uses `claude-sonnet-5-6` as executor and `claude-opus-5-6` as advisor.